**Q: I saw that `agentpolicy resume` in openshell-policy sends an interrupt. I take it that's harmless for a refused session, since nothing is running?**

Correct: no worker serves a refused session, so the interrupt cuts off no work. In the openshell-policy reference (anthropics/claude-quickstarts), `agentpolicy stopped` records each refusal of a stopped Managed Agents session as a `refused` ledger entry naming the session's environment. `resume` finds the sessions through those entries, because listing work items is the worker's route. Using the operator's API credential, it reads each covered session's work item, force-stops those still `stopping`, and sends each of those sessions `user.interrupt`, which closes the open tool call. Every step gets a `release` entry. The session's next message then runs.